A developer maintaining an internal sales-proposal plugin sees his error handler crash: the scan errored, but the explanation field came back empty. He assumes it is a glitch and looks for a way to rescan.

The empty value has a meaning. In the Plugins API on Claude Platform, a `content_scan` with `status` `errored` and `reason` `null` says that a compliance configuration prevented the scan. Examples are customer-managed encryption keys and zero data retention.

While that configuration is in place, no new scan can run. What he can do is store a new version, which is not scanned and reads `content_scan: null`. His handler should tell that apart from a `null` `reason` inside an errored scan object. After the configuration is gone, he gets a new scan.